**`BetaManagedAgentsSystemContentBlock`**

`BetaManagedAgentsSystemContentBlock` is the content block used in a mid-conversation system message in the Claude Managed Agents beta Sessions API. It is text-only. The object has two fields: `type`, whose value is `"text"`, and `text`, a string holding the text content with a minimum length of 1.

```
type: "text"
text: string   (minLength: 1)
```